Tom is writing a thin HTTP wrapper so that his logistics team can stop bulk Claude jobs from an operations console. He needs to decide which header fields the wrapper's cancel function should expose, and whether to mark them as mandatory.

For the Cancel a Message Batch endpoint of the Claude API, `POST /v1/messages/batches/{message_batch_id}/cancel`, two headers are listed, and both are optional strings: `anthropic-version` and `anthropic-workspace-id`. Tom can model each as an optional string argument and send it when a value is present.

A version header looks like `anthropic-version: 2026-10-21`. The workspace header appears in the request form for Claude Platform on AWS as `anthropic-workspace-id: $ANTHROPIC_AWS_WORKSPACE_ID`. Authentication is a separate matter: a direct Claude API call carries `Authorization: Bearer $ANTHROPIC_API_KEY`.